SailPoint and Saviynt each offer a Claude Compliance API integration that aggregates users, groups, and roles. SailPoint does so to streamline identity and access management, collecting an organization's users, groups, and roles. Saviynt does so to streamline identity governance for Claude Enterprise, enabling centralized visibility, automated access certifications, and lifecycle management.